File-change notices and similar system context get appended by Claude Code in the middle of a conversation, and the resulting block is marked for prompt caching whichever provider or connection is in use. At their own endpoints, Microsoft Foundry, Google Cloud's Agent Platform and Amazon Bedrock (Mantle endpoint included) treat it identically to the Claude API. The exception is a session with `CLAUDE_CODE_DISABLE_EXPERIMENTAL_BETAS` set, where the block goes out uncached.